"Will this tell me when a new AI law passes?" asks Denise, the general counsel of a mid-sized retailer, who would like to stop scanning regulator newsletters every Monday.

On its own, it won't. The reg-gap-analysis skill in Anthropic's claude-for-legal repository describes itself as "the manual version." It does not track regulatory changes proactively, and it runs only when someone points it at a change, for example:

```
/ai-governance-legal:reg-gap-analysis "EU AI Act high-risk provisions"
```

Automatic watching belongs to a different plugin, `regulatory-legal`. If that plugin is installed, it monitors feeds and triggers the gap analysis by itself when something relevant changes. Without it, Denise or her team still has to notice the new rule and start the skill by naming the regulation, pasting its text or attaching a document.